The same member can show up twice in a list of people who asked for a directory connector: asking again after a decision adds another entry, since entries are counted per request. Requests from people who are not current members are left out, and when no current member has asked for the connector at all, the response is a `404`. This behavior belongs to List Connector Request Requesters (`GET /v1/organizations/connector_requests/{directory_connector_id}/requesters`) in the Claude API's Connectors API, a beta limited to Claude Enterprise organizations without HIPAA readiness enabled.